A warehouse team gives its inventory agent a tool of its own for placing restocking orders. The developer sets a permission policy on the tool, but the handler code places an order whenever a call arrives, without checking the call's outcome under that policy.

In Claude Managed Agents (beta), custom tools run in your application. They do not execute in the sandbox, where `bash` and the file tools run. The limits on a custom tool are your code and the tool's permission policy, and the policy counts only if your code acts on each call's outcome.

The restocking handler therefore needs to look at the outcome of every call and place the order only when that outcome permits it. Any further checks, such as validating quantities, belong in the application too, because Managed Agents security settings do not secure custom tools.